A game programmer wants to return to an early point in a long Claude Code conversation. He opens the rewind menu and taps an arrow key dozens of times, then looks for shortcuts specific to this list and finds none.

The message list in the rewind menu is driven by the Select actions, the ones for generic select and list components, with their default keys. Any `Select` bindings in his `~/.claude/keybindings.json` apply there as well. `Home` and `End` jump to either end of the list, which spares him the repeated tapping.

A `MessageSelector` context exists, but it has no actions or default bindings of its own. Its purpose is to change a key for this list alone: he binds a Select action, such as `select:accept`, in a `MessageSelector` block. Before v2.1.283, the list ignored `Select` bindings and had separate actions.